**`GET /events` and `POST /` in a Claude Code channel sample**

`GET /events` and `POST /` are the two HTTP paths served by `webhook.ts`, a sample Claude Code channel (an MCP server that pushes events into a session). `GET /events` keeps a server-sent events (SSE) stream open and writes every outbound message to it as `data:` lines, which covers both Claude's replies and relayed permission prompts. `POST /` handles the inbound direction, accepting messages sent toward the session. Together they let curl exercise traffic both ways. Channels are a research preview feature, and Team or Enterprise organizations need to enable them explicitly.